A private equity team evaluating a deal may want a fast view of how internal rate of return (IRR) and multiple on invested capital (MOIC) shift when the entry multiple, leverage, exit multiple, growth or hold period changes. Anthropic's anthropics/financial-services repository on GitHub covers this need with quick IRR/MOIC sensitivity tables, produced by a skill inside the valuation-reviewer agent plugin. That skill is named returns-analysis, and its file path is `plugins/agent-plugins/valuation-reviewer/skills/returns-analysis/SKILL.md`.